**Design note: why Claude Enterprise domain claiming has prerequisites**

Domain claiming moves personal Claude accounts (Free, Pro, Max) on a verified domain into an Enterprise workspace. It begins with domain capture, enabled by the **Migrate accounts using your domain** toggle under Security in Organization settings > Organization and access. Domain capture enforces one organization-level rule: no non-Enterprise accounts can exist on the verified domain. It can't be undone, and the admin UI asks for a prominent confirmation before it takes effect.

The rule applies in two directions. New accounts created on the domain go directly through single sign-on (SSO) and the Enterprise workspace, with no personal account created. Existing personal accounts that haven't migrated by the 30-day deadline are deactivated. Their owners get a fresh Enterprise account by default and receive their data by email, but the personal account is no longer accessible.

With personal accounts gone, people need a working path into the Enterprise workspace. The four prerequisites exist to prevent lockouts: organization creation is restricted on the verified domain, DNS domain verification is complete, SSO is actively enforced and not merely configured, and JIT provisioning or SCIM is enabled.

One risk remains for the admin to handle. A person missing from the organization's identity provider (IdP) can't sign in to the Enterprise workspace, and the deadline also removes their personal account. They stay locked out until IT adds them. Admins should therefore add everyone who needs access to the IdP before enabling the claim, review the affected accounts before turning on domain capture, and confirm that all affected users are in the IdP before the deadline.